**Q: A teammate saw `tunnel-client` at `v0.4.9` and announced that our Claude Enterprise MCP tunnel is years behind 3.0.0. Are we really that far back?**

That version alone doesn't put you behind. A release of the Claude Enterprise MCP tunnel stack takes its name from the Helm chart version, and the container images inside it can have different numbers. Release 3.0.0, dated December 15, 2026, shipped `tunnel-client` `v0.4.9` as its tunnel client image and `tunnel-gateway` `v1.0.0` as its proxy image. Only the chart, `tunnel`, was numbered `3.0.0`.

So `v0.4.9` is the client version that release 3.0.0 included. To confirm your release, run `helm list -n mcp-tunnel` on an install made with `helm`, or on Docker Compose match the image digests in the deployment directory's `.env` file.